**Workflows, tuning and troubleshooting for scvi-tools models**

Running a scvi-tools model raises practical questions: which steps to follow, how to set the parameters, and what to do when something goes wrong. A researcher using SCANVI for cell type annotation or DestVI for spatial deconvolution can get all three kinds of help from Claude, organized model by model. The help comes from the scVI-Tools skill bundle, available for Claude Code and Claude.ai.